**Getting a 409 when adding a second credential for the same MCP server**

*I wanted one token for reading and another for writing, both in the user's vault.*

Each key can appear only once among a vault's active credentials in Claude Managed Agents (beta). For MCP credentials (`mcp_oauth`, `static_bearer`, `wag`) the key is `mcp_server_url`, and for `environment_variable` credentials it is `secret_name`. Creating a second active credential with the same key, such as another one for `https://mcp.linear.app/mcp`, returns a 409.

Editing the first credential's URL to make room isn't possible either, because both keys are immutable. To change an `mcp_server_url` or a `secret_name`, archive the credential and create a new one with the value you want.